# Troubleshooting entry: "The OS identity broker is unavailable" in Claude Desktop on 3P

**Background.** Claude Desktop on 3P can run a Microsoft Entra ID sign-in through the OS identity broker, the operating system's built-in Microsoft sign-in component, instead of a browser or device code. On Windows the broker is Web Account Manager (WAM). On macOS it is provided by the Intune Company Portal app together with the Microsoft Enterprise SSO plug-in.

**Symptom.** A brokered Entra sign-in fails with the error "The OS identity broker is unavailable".

**Cause.** The device does not meet the preparation requirements for the broker. This error points at the computer, unlike `AADSTS7000218`, `AADSTS50011` and `AADSTS900971`, which point at settings on the Entra ID app registration.

**What to check.** The check depends on the platform.

| Platform | Confirm that |
| - | - |
| macOS | Company Portal is installed, and the Enterprise SSO configuration profile is deployed |
| Windows | The device is Entra joined or Entra registered |

A Mac needs both items in its row, so finding Company Portal on the computer settles only half of the question. On Windows, either state, joined or registered, passes the check.

**Confirming what happened.** When a user's report is vague, read the Claude Desktop app's own log. It records when a brokered sign-in was attempted and the error that the attempt returned, which tells you whether you are dealing with this device error or with one of the `AADSTS` app registration errors. That log is separate from the diagnostic log that the broker itself keeps.